A product manager at a social app has to convince her team that response quality differs enough between AI providers for users to notice. She looks for a test where the people judging didn't know which model they were reading. ChatPlace, an AI growth platform for Instagram creators, ran such a test while choosing a provider. In its blind comparison with early testers of the product, nine out of ten users preferred Claude's responses, according to Anthropic's case study of the company. ChatPlace had tested multiple providers, and one of its deciding capabilities was conversational authenticity, since earlier experiments with other models had produced text that audiences read as robotic. It settled on Claude Opus, Sonnet and Haiku.